Before adopting code that calls `claude-fable-5`, a developer may want to confirm where that model is in its lifecycle. Claude Fable 5 is a legacy model that is still available, with the status Active (legacy). The same check can be made for any other Claude model the code mentions, since Claude Platform lists lifecycle status for all of them on one page: "Model deprecations," at https://platform.claude.com/docs/en/about-claude/model-deprecations.